The 2025 Claude 4 Invite Sweepstakes handled its prize, a four-month Claude Max 5x Plan subscription, according to whether the winner already paid for Claude. Winners who were current subscribers received a pro-rata refund, meaning a proportional refund, for their remaining subscription time. Winners who were non-paying users received the Claude Max 5x subscription at no cost.